**In a long Claude Code chat with lots of images, I see "was removed" on every turn and Claude ignores my newest screenshots. Known bug?**

Yes, on versions before v2.1.299. The line `API Error: an image in the conversation could not be processed and was removed.` means the API refused an image, such as one over its size or dimension limits. In a long conversation with many images, those older Claude Code versions could remove the images you attached last instead of the one that was actually over the limit.

As a result, the `was removed` line repeated on every turn, and Claude never saw your new images. Update Claude Code to v2.1.299 or later.